A contractor building a search feature for a law firm's memo archive has two working Python classes, one for embedding search and one for keyword search. Every new feature he writes calls both of them separately, and the duplicated calls are spreading across his code.

Claude Academy's "Claude with Amazon Bedrock" course shows how to collapse this in its multi-search RAG pipeline. There, `VectorIndex` handles semantic search with vector embeddings and `BM25Index` handles lexical search with BM25. The two classes share nearly identical APIs. Each has `add_document()`, which adds a text chunk, and `search()`, which returns chunks along with their scores. Because the method names and jobs line up, both can be wrapped in a single `Retriever` class without much effort. If his classes expose those same two methods, the rest of his application can talk to one `Retriever` in place of two indexes.